Searching her own web-server logs has told the developer of a wedding-toast drafting app nothing about what she wants to know: has a person at Anthropic ever looked at the text her app sends to Claude?

Claude Platform answers this through Access Transparency, which creates a record each time someone at Anthropic views an organization's data. The records are `anthropic_access` events, and they arrive in the Activity Feed of the Compliance API. She reads that feed and looks for events with that name.

Access Transparency doesn't cover every piece of data in an organization, and an event exists only for access that it covers. It also has to be on, either for the workspace that the app uses or for the entire organization.